Thirty slides are too much to hold in working memory reliably, according to Anthropic's instructions for checking a pitch deck. For that reason Claude is directed to save the deck's extracted text to a file, where a number-checking script can process it. Each line keeps a record of its originating slide, since all findings must point to specific slides. These reading instructions come from ib-check-deck, a skill in the Pitch Agent plugin of the anthropics/financial-services repository.